Collecting the files that Claude writes while running code takes two steps in the Anthropic Go SDK. Inspect `b.Content.Type` before anything else, since the content is a union, then loop over `b.Content.Content` and read each item's `FileID`. Here `b` is a `BashCodeExecutionToolResultBlock`, the block returned by `CodeExecutionTool20260521Param`, a non-beta param used on `client.Messages.New`.

```go
switch b := block.AsAny().(type) {
case anthropic.BashCodeExecutionToolResultBlock:
    if b.Content.Type == "bash_code_execution_result" {
        fmt.Println("stdout:", b.Content.Stdout, "exit:", b.Content.ReturnCode)
        for _, output := range b.Content.Content {
            fmt.Println("file:", output.FileID)
        }
    }
}
```